"Systems and environments" and "process knowledge" are two items in the readiness checkpoint of the agent playbook from Anthropic's forward deployed engineering (FDE) team. The first means source systems and APIs are named, credentials and network paths are confirmed, and a test environment mirrors production, so that neither the MCP servers nor the prod environment is blocked later. The second means current standard operating procedures (SOPs), documented decision logic, and the edge cases that experienced people handle by instinct.